**Q: My MCP server's UI resources vanished from the @-mention suggestions in Claude Code. I assume that means they can't be read at all anymore?**

They can still be read. Claude Code 2.1.281 changed MCP resource lists to skip MCP Apps UI resources. That affects two places: the resource list tool and the @-mention suggestions you noticed. The change concerns listing, and the changelog states that "reading one by URI still works". An MCP Apps UI resource is therefore hidden from those two lists as of 2.1.281, but it stays reachable for anyone who supplies its URI directly.